**Restoring the review after turning it off for a proxy**

Suppose you turned off `CLAUDE_CODE_AUTO_MODE_SERVER` on your Claude Code self-hosted runners (public beta, Team and Enterprise plans) because of a gateway or proxy. Getting auto mode's server-side review back takes two steps in order: make the gateway or proxy pass the review through, then delete the variable. Look for it in the `env` setting, the runner's environment variables and any wrapper script. The log entry that calls for this is an `auto mode server check` line ending `off reason=variable_off`. It requires v2.1.341 or later on runner and session and may be reworded in any release.